**The Friday tally**

Every Friday afternoon, Joon scrolls through a facilities request channel in Slack, counts the week's posts and writes a recap for his manager. The format drifts, so weeks are hard to compare, and a request occasionally slips by unassigned.

Claude Tag offers routines, which are scheduled jobs that Claude runs in a channel. Joon creates one in plain language:

```text
@Claude every Friday at 3pm, post a summary of this week's requests: how many, top themes, and anything still unrouted.
```

The prompt names both the schedule and the contents of the post. Claude therefore posts the same shape each week, and Joon can compare it with the previous one. Asking for anything still unrouted adds a sweep for dropped requests to the recap. He should check the channel's existing routines first, because someone else may already have set one up.